**Q: So when a diagram drops off later problems on a k12-lesson-differentiation math worksheet, students aren't told about it. True?**

True. The math reference of Anthropic's k12-lesson-differentiation skill instructs Claude: "Do not announce scaffold removals to students." If a scaffold is printed on Problem 1 but not on Problem 3, its absence is silent, with no label, aside or comment. The reference gives two examples of wording to leave off: "(No organizer this time)" and "Try it without the diagram". The support simply does not appear, and students encounter the problem on its own terms. This instruction belongs to rule R6, titled "Invisible modifications."